Commits and pull requests in the Claude Code VS Code extension can be handled by Claude on request. When you are done reviewing the edits Claude made, ask it to commit them or to open a pull request. The request is written like any other prompt, in the prompt box at the bottom of the chat panel, and sent by pressing `Enter`.